`runner_id`, `runner_pool_id`, `session_id` and `agent_id` are optional fields on the Claude Compliance API's `claude_code_credential_revoked` activity that name the subject of a Claude Code revocation. `runner_id` (for example "ccrunner_01HX..."), `runner_pool_id` ("ccpool_01HX...") and `session_id` ("cse_01HX...") are used when the revocation targeted every credential delegated from that runner, runner pool or session. `agent_id` ("cagt_01HX...") is used when it targeted every session created by an agent identity.